# How to finish setup after an administrator copies your Claude Desktop on 3P data

Claude Desktop on third-party (3P) keeps conversations and settings on the device. When an administrator copies that data to the same paths on a new device, your chats and projects arrive, but several items need your attention before everything works again.

**Credentials and connections**

1. If the app asks you to sign in to the inference provider, sign in.
2. If you saved the provider API key in the in-app configuration window, enter the key again.
3. Reconnect every connector.

**Code sessions and plugins**

4. Enter the environment variables for your Code sessions. Take them from their original source, because the app masks saved values.
5. Give each plugin any keys, sign-ins, or settings it needs.
6. Set command permissions for your plugins.

**Projects that you use from Chat**

Repeat these steps in each such project:

7. Click **Add** next to **Folder**.
8. Select **Choose a different folder**. When the menu offers **Choose a folder** instead, select that first.
9. Pick the same folders that the project used before.
10. Start a new conversation in the project.

In Claude Desktop 20.3155.0 or later, one of the folders to pick in step 9 is the folder that holds the files you added under **Files**. The project's page looks different after the copy: it shows that folder in the **Folder** row and does not list the files under **Files**.